You have just written a resource function for your MCP server and want it to appear in Claude Code's `@` menu. What to do depends on where the server runs. For a server hosted elsewhere, deploy the updated code. For one on your computer, remember that Claude Code launches it at the start of every session, which is why the step there is starting a new Claude Code session.